**Is there an undo if I remove the wrong channel from Claude Tag? What should I save first?**

There's no undo. A removal is permanent, so do two things before sending the request.

First, open the channel in claude.ai and review it. Removal also deletes configuration that the Claude Tag API doesn't expose, such as the channel's list of plugins, so an API-only review would miss it.

Second, export any transcripts you have to keep. When you look for them, note that they identify the channel by its agent ID.

Only then send the delete request, which deletes the channel's configuration, sessions, memory, routines (scheduled tasks), and artifacts. The Claude Tag API is a beta offered to Claude Enterprise organizations only.